**Agent Platform usage and Claude billing**

Agent Platform usage is how Google Cloud bills Claude Models on Google Cloud (Google managed). Agent Platform, formerly Vertex AI, is the part of Google Cloud in which Google operates the Claude models. The billed usage includes what people send from Claude Code and from Claude Desktop when those apps reach Claude through the company's Google Cloud project, which must have billing on.